**Register a domain** is a tenant-level check on the Readiness page of the Claude for Government tenant admin portal. While it is unfinished, the tenant has no verified domain, and until at least one domain is verified only tenant administrators can sign in, which they do by emailed link. The tenant administrator clears this check personally, under **Domains**.